`limit` controls how many matching tools come back from one search by the Claude API tool search tool, the server-side tool that lets Claude find and load tool definitions on demand. Claude is the one who sets it, as part of its search input. Valid values are integers from 1 to 10,000. When a search has no `limit`, it returns up to 5 matching tools.